`client.beta.messages.tool_runner(...)` in Claude's Python SDK accepts `stream=True`, which makes the beta tool runner yield `BetaMessageStream` objects as you iterate it. The tool runner executes your tools whenever Claude calls them. Each `BetaMessageStream` carries the events of one turn, and its `get_final_message()` method returns that turn's accumulated message. Here `calculate_sum` is a tool defined with the `@beta_tool` decorator.

```python
client = anthropic.Anthropic()
runner = client.beta.messages.tool_runner(
    model="claude-opus-5-6",
    max_tokens=1024,
    tools=[calculate_sum],
    messages=[{"role": "user", "content": "Add 64 and 19."}],
    stream=True,
)

for message_stream in runner:
    for event in message_stream:
        print(event)
    print(message_stream.get_final_message())
```